Event streams in self-hosted Claude Managed Agents stay open for only 1 minute past the expiry of a single sign-on token, a behavior that releases after 0.17.0 introduced. Closing the stream doesn't stop the turn, and no error reaches the client. A client should reconnect using a fresh token, then list past events to recover whatever it missed while it was disconnected. Plan this client change when upgrading from 0.17.0 or earlier.